**One `user_profile.program_status_updated` event, traced from subscription to action**

This trace follows a single webhook event through a platform that provides Enterprise Frontier Safeguards (EFS) to its customers on Claude Platform, the only place where organization webhooks are available.

**Stage 1: the endpoint is subscribed.** An administrator can select **Program status updated** for an organization webhook endpoint in the Claude Console. A developer gets the same result through the API by listing the event name in `enabled_events`:

```json
"enabled_events": ["user_profile.program_status_updated"]
```

Java and PHP spell the field `enabledEvents`, while C# and Go use `EnabledEvents`. An organization approved to offer EFS usually doesn't need to request access to webhooks. If registration comes back with a 403 or 404 error, the webhook registration fixes apply.

**Stage 2: the event arrives.** It says only that a customer's status might have changed. The handler takes `data.user_profile_id` from it.

**Stage 3: the profile is retrieved.** The handler fetches that user profile and reads `programs.efs` (C#, Go: `Programs.Efs`). This value drives the decision, and it can be newer than the event that prompted the lookup.

**Stage 4: the lookup may fail.** A 404 error here means that the user profile was deleted. It shares a number with the registration error in Stage 1 but has a different cause.

**The event that never comes.** Some changes produce no status change event, so the platform also reads `programs.efs` for every customer on a schedule. Without that schedule, a withdrawn approval could first show up as Anthropic refusing the customer's requests in a workspace with EFS on.